P1 (Critical) is the top level of the P1–P4 priority framework in the ticket-triage skill of Anthropic's customer-support plugin. Its criteria are a production system down, data loss or corruption, a security breach, or all or most users affected. Indicators are that the customer cannot use the product at all, data is being lost, corrupted or exposed, a security incident is in progress, or the issue is worsening or expanding in scope. The SLA (service-level agreement) expectation is a response within 1 hour, continuous work until the issue is resolved or mitigated, and updates every 1-2 hours.